Suppose teammates share one HTTP MCP server definition in Claude Code, each holds a different API key, and some need to point at another base address than `https://api.example.com`. The key can be read from an `API_KEY` environment variable, and the address from `API_BASE_URL` with the usual address as its fallback and `/mcp` added at the end. Both are done with variable expansion in the `url` and `headers` fields of `.mcp.json`:

```json
{"mcpServers": {"api-server": {"type": "http", "url": "${API_BASE_URL:-https://api.example.com}/mcp", "headers": {"Authorization": "Bearer ${API_KEY}"}}}}
```